# Decision guide: is the memory tool the right fix for your context problem?

The Claude API has first-party support for three context strategies. Compaction distills the context window into a summary. Tool-result clearing drops old, re-fetchable results and keeps the record that each call happened. The memory tool, `memory_20250818`, lets the agent write notes to external storage that your application implements. Figures below come from the Python demo in the Claude Cookbook's context engineering notebook (March 20, 2026).

**Is one session's window filling up? Choose compaction or tool-result clearing.** Both operate on the current context, and memory does not. In the demo's first session, four file reads took the context from 3,296 to 168,218 tokens with memory enabled. The run ended after 8 turns at 171,935 tokens, its peak, and logged 0 context events.

**Will a later session need what this one learned? Choose memory.** Neither clearing nor compaction helps when a new session opens with an empty window. The first session condensed four reviews of roughly 27,000 tokens apiece into a single Markdown file, `/memories/aging_model_organisms_comparison.md`, written with the `create` command and measuring about 2,999 tokens. A follow-up task covering eight organisms then ran both ways:

| Follow-up session | Reviews read | Context after the reads |
|---|---|---|
| Empty `/memories` | 8 | about 333,000 tokens |
| With the saved notes | 4 | about 170,000 tokens |

The empty-memory run had to search afresh and repeat four reads, finishing in 9 turns with a peak of 333,977 tokens. The run with notes skipped those four documents.

**Do both problems apply?** The run with notes still held about 170,000 tokens, because the four new documents entered its window. Memory avoided the repeated reads, and the remaining load is the kind of context that compaction and clearing act on.